**Reference table: the four oldest starting points for Claude Sonnet 5.6**

Messages API code written for Claude Sonnet 4.6, Claude Sonnet 4.5, Claude Sonnet 4, or Claude Haiku 4.5 needs work beyond the steps that every migration to Claude Sonnet 5.6 shares. The Claude Sonnet 4 column also covers earlier Sonnet models, such as Claude Sonnet 3.7.

All four models take these steps:

* Replace thinking budgets with an effort level.
* Replace forced tool use with `auto` and strict tools.
* Remove sampling parameters, such as `temperature`.
* Replay stored conversations through the account that produced them.
* Replace regional endpoints, if calls go through Claude Models on Google Cloud (Google managed).
* Budget for more text and image tokens, and update code that rescales image coordinates.
* Plan capacity without Priority Tier, if a commitment exists.

The remaining steps vary by model:

| Step | Sonnet 4.6 | Sonnet 4.5 | Sonnet 4 | Haiku 4.5 |
| --- | --- | --- | --- | --- |
| Replace assistant prefills | No | Yes | Yes | Yes |
| Check tool input parsing | No | Yes | Yes | Yes |
| Remove unneeded beta headers | No | Yes | Yes | Yes |
| Replace `output_format` | No | Yes | No | Yes |
| Replace a rejected advisor, expect encrypted advice | Yes | No | No | Yes |
| Limit batch requests to 128,000 output tokens | Yes | No | No | No |
| Update text editor and code execution tools | No | No | Yes | No |
| Handle the context window stop reason | No | No | Yes | No |

The Claude Haiku 4.5 and Claude Sonnet 4.5 columns match in every row except the advisor row. Claude Sonnet 4 gains two steps over Claude Sonnet 4.5 and loses the `output_format` step.